**Knowing what a delete shortcut removed in Claude Code**

Press `Ctrl+K` to cut to the end of the line in a Claude Code prompt, and you can have the removed text announced. The same happens when `Ctrl+U` or `Cmd+Backspace` clears back to the start of the line, and when you delete words using `Ctrl+W`, `Alt+D`, `Ctrl+Backspace` on Windows, or `Option+Delete` on macOS. These announcements come from screen reader mode, the plain-text interface for screen readers such as NVDA and VoiceOver, which you have to turn on yourself.